**Huge request volume, latency matters most. Model and price?**

Claude Haiku 5.5, model ID `claude-haiku-5-5`, fits that profile. It is the fastest of the current Claude models and is intended for high-volume, latency-sensitive tasks. Pricing starts from $0.10 per input MTok and from $0.50 per output MTok, with MTok standing for one million tokens. Both figures are listed as "from" prices, so read them as starting rates when you estimate spend. Like the other current models, Claude Haiku 5.5 accepts text and image input, produces text output, has multilingual capabilities, and supports tool use.